Simple Chat App, the Claude Agent SDK demo in the GitHub repository anthropics/claude-agent-sdk-demos, uses in-memory storage for its chats, so its data is lost when the server restarts. The storage code is in `server/chat-store.ts`. Among its production considerations, the app's README recommends replacing the in-memory `ChatStore` with a database, and notes that persisting agent sessions across restarts also requires saving and restoring the SDK's conversation transcripts.